**Browser tool config objects in the Claude beta Messages API**

`BetaBrowserMiddleClickConfig`, `BetaBrowserMouseMoveConfig`, `BetaBrowserNavigateConfig`, `BetaBrowserNewTabConfig` and `BetaBrowserReadConsoleConfig` are objects defined in the Claude beta Messages API. Each holds the config overrides for one tool of the `browser` toolset. In the same order, they belong to `middle_click`, `mouse_move`, `navigate`, `new_tab` and `read_console`. These config types are distinct from the tools' input types, such as `BetaBrowserNavigateInput`.